Three small obstacles slow down a junior developer building a Zoom chat bot for an events agency. He wants to lay out a rich message visually, receive Zoom's event callbacks on his own machine, and try API requests before writing code for them.

The Zoom plugin's `build-zoom-team-chat-app` skill names one tool for each need when building Zoom Team Chat integrations. The App Card Builder, at `https://appssdk.zoom.us/cardbuilder/`, is a visual card designer for the message layout. ngrok (`https://ngrok.com/`) is listed for local webhook testing, which covers the callbacks. Postman (`https://www.postman.com/`) is listed for API testing.

Of the three, ngrok also shows up in the skill's getting-started checklist for the Chatbot API, the integration type that sends messages as a bot. There it comes after configuring the Bot Endpoint URL and Slash Command and before implementing the webhook handler.